**Q: Our style-guide memory was last touched four months ago. My teammate says all its versions must have been purged at day 30. True?**

Your teammate has the general rule but is missing its exception. In Claude Managed Agents memory stores (beta), a memory version is the immutable record written each time a memory changes, and the standard retention is 30 days from when it's written. The recent versions of a live memory, though, are always kept no matter how old they are.

A memory that seldom changes, like your style guide, might therefore still have history from well beyond 30 days ago. The exception applies to recent versions of live memories only. Other past versions might be deleted after 30 days, so export anything you need for longer through the API.